**So with Okta federation, my service's Okta JWT is the credential for the Claude API itself, right?**

Not quite: the JWT is what you exchange, and the Claude API call uses the token that comes back. In Workload Identity Federation with Okta, your workload authenticates to Okta as a service application through the OAuth 2.0 `client_credentials` grant and receives a signed JSON Web Token (JWT). It then exchanges that JWT with Anthropic for a short-lived access token and calls the Claude API with it.

Both legs have to work from wherever the workload runs. It must be able to request a token from Okta's `/v1/token` endpoint, and it must be able to reach `api.anthropic.com`.